`delivery_health.traces` holds a destination's delivery fields in the Claude API's telemetry destinations API when a request omits the `anthropic-beta: telemetry-destinations-2026-08-11` header. A destination is an OTLP endpoint that receives OpenTelemetry spans from the API. The names changed as follows:

| In the beta | Without the header |
| --- | --- |
| `delivery_health.last_error` | `delivery_health.traces.last_error` |
| `delivery_health.last_success_at` | `delivery_health.traces.last_success_at` |
| `delivery_health.last_error_at` | `delivery_health.traces.last_error_at` |
| `id` in the response to a delete request | `telemetry_destination_id` |

Responses to requests that keep the header still use the left-hand names.